# Troubleshooting: clicks land in the wrong place with the SDK computer toolset

**Applies to:** drivers that subclass `BetaAbstractComputerToolset20260801`, the beta class for Claude's computer use tool in the Python and TypeScript SDKs. A driver is the code that operates the desktop.

**Symptom: clicks fall short of the target, toward the upper left.**
Check whether your screenshots are smaller than the display. Claude expresses every point in the pixels of the screenshots you return. This covers each `coordinate`, each `start_coordinate` and both corners of a `zoom` `region`. The SDK does no scaling and forwards the numbers untouched, so the driver has to convert them to display pixels before acting.

**Symptom: the cursor position Claude receives doesn't match the screenshot.**
The conversion is probably one-way. Whatever `cursor_position` reports has to be brought back from display pixels to screenshot pixels.

**Symptom: `zoom` shows the wrong area.**
Apply the same scale factor to the `region` that you apply to click points.

**Symptom: clicks go astray right after a `zoom`.**
Look for code that reads later points relative to the zoomed image and remove it. A `zoom` result leaves the coordinate space as it was, and the points that follow still refer to the full screenshot.

**Symptom: the conversion function fails on some `left_click` calls.**
The coordinate is optional. In TypeScript, `input.coordinate` is `[x, y]`, or null or undefined for a click at the cursor's current spot. Scrolls without a `coordinate` also act at the cursor. Convert only when a point is present:

```typescript
const point = input.coordinate ? toDisplay(input.coordinate) : input.coordinate;
await this.display.click(point, input.text);
```

Here `toDisplay()` is your screenshot-to-display function and `this.display` is your desktop wrapper.

**Symptom: shift-clicks behave like plain clicks.**
On `left_click`, `input.text` carries the modifier key to hold, such as "shift", so pass it along. The method needs no return value; Claude reads "Clicked."